**Q: Every time I start Claude Code I end up re-explaining how our project does things. Is there a way to make it remember?**

Run this command once per project, at the Claude Code prompt:

```
/init
```

It generates a file named `CLAUDE.md` at your project root that captures your codebase's conventions. Claude reads `CLAUDE.md` automatically at the start of every session, so later responses are already tailored to your project and you don't have to load the file yourself.

This is the single highest-value setup step in Claude Code, and it's worth doing before you finish your first day. Since the command works per project, run `/init` in each separate project where you use Claude Code.